A developer at a law firm is building a tool that gathers employees' claude.ai conversations and uploads for a litigation review. So far, the plan is to ask each employee to copy out their chats by hand.

The Compliance API has chat, file, and project endpoints for this job. They let compliance reviewers retrieve and delete claude.ai chats, file uploads, projects, and project attachments. Their supported uses include eDiscovery (electronic discovery) exports, data loss prevention (DLP) enforcement, and account-deletion responses.

Two limits shape the design. The endpoints are available only to Claude Enterprise organizations, so the firm must be one. They also cover claude.ai chats, files, and projects specifically. If the review needs transcripts of sessions in apps such as Cowork and Claude Code, the developer handles those separately, through the Compliance API's session transcript retrieval.